**Q: Could someone give me a starter config for Claude Code? I want my npm scripts to run freely, a confirmation before anything gets pushed to git, and my `.env` kept off limits.**

This `settings.json` covers all three, and it also picks a starting permission mode:

```json
{
  "permissions": {
    "allow": ["Bash(npm run *)"],
    "ask": ["Bash(git push *)"],
    "deny": ["Read(./.env)"],
    "defaultMode": "acceptEdits"
  }
}
```

The `allow` entry approves `npm run` commands with no prompt. The `ask` entry makes Claude Code check with you before `git push`. The `deny` entry blocks reads of `.env`, though a script that opens the file itself can still reach it unless the sandbox blocks that. Finally, `defaultMode` starts new sessions in `acceptEdits`. In a project's `.claude/settings.json`, the `allow` rule applies only after you accept the workspace trust dialog.